# The Individual Contributor License Agreement of the Anthropic SDK for Rust

The Anthropic SDK for Rust gives Rust applications access to the Claude API, and its code lives in the GitHub repository anthropics/anthropic-sdk-rust. That repository contains a file named CLA.md, which holds the Individual Contributor License Agreement ("Agreement") v2.2. The project is owned and managed by Anthropic, PBC, which the agreement calls "the Company."

A Contributor License Agreement, or CLA, sets out the license terms that come with work a person or entity submits to a project. This one states that the Company must have a signed CLA on file from each Contributor, indicating agreement with its license terms. The stated reason is to clarify the intellectual property license granted with Contributions from any person or entity. By its own account, the agreement is "for your protection as a Contributor as well as the protection of the Company and its users."

Its terms reach forward in time. A Contributor accepts them for Contributions submitted to Anthropic, PBC both now and in the future. The Company makes a commitment in return: it shall not use those Contributions in a way that is contrary to the public benefit or inconsistent with its bylaws. The bylaws that matter are the ones in effect at the time of the Contribution.

Signing does not change a Contributor's rights to use their own Contributions for any other purpose. The agreement grants a license to Anthropic, PBC and to recipients of software that Anthropic, PBC distributes. Apart from that license, the Contributor reserves all right, title and interest in and to the Contributions.